**A trivia game moves to Claude Sonnet 5.6**

A trivia game needs a bare A, B, or C from `claude-sonnet-5-6`. Its old Python code ended `messages` with this entry and then glued the reply onto it:

```python
{"role": "assistant", "content": "The answer is ("}
```

Claude Sonnet 5.6 answers that with a 400 error. The game drops the entry, tells Claude in the system prompt (`system`) to give only the answer's letter, raises `max_tokens` to fit the whole response, and takes the letter from the `text` block with nothing attached in front. The removed entry is called a prefill.